An operations manager refuses to approve a pilot in which Claude condenses vendor agreements. Her rule is that the pilot goes ahead only when every test passes, and the latest run had a few failures.

The Claude Cookbook guide "Summarization with Claude" (August 2024) sets a different bar. Claude's summaries are not benchmarked against 100% accuracy. They are benchmarked against how well a person could perform the same complex task themselves. In the guide's own recorded run, which compared Claude 3.5 Sonnet with Claude 3 Haiku on notional data, the best performer was Claude 3.5 Sonnet at a 66% pass rate across all evaluations, and the guide called that a beginning. The manager can have her team summarize a handful of the agreements by hand, judge those by the same criteria as Claude's output, and decide on the pilot from that comparison.